what-if-the-detective-built-this is the skill included in the "What If the Detective Built This" plugin, which Lex lists in the Claude marketplace. Its description gives its use as investigating suspicious results at a specific moment: before a payment is approved or before someone acts on a claim. The skill's name is the plugin's title written in lowercase with hyphens.